Consider a Claude API request that specifies neither `thinking` nor an effort level. Sent to the previous Sonnet, it runs adaptive thinking at effort `high`, using levels recalibrated from those of Claude Sonnet 5. Sent to the current Sonnet, the identical request gets effort `medium`, because the default was lowered. The first model is Claude Sonnet 5.5 and the second is Claude Sonnet 5.6.